Amara runs a check that rejects Claude Code requests lacking a ticket number. One afternoon the server behind the check hung, and a request with no ticket went straight through to Claude.

Her check is an HTTP hook on `UserPromptSubmit`, the event that runs before Claude processes a prompt. When a command, HTTP, or MCP tool hook on this event hits its timeout (30 seconds by default), Claude Code cancels it and throws away its output, `additionalContext` included. The prompt still goes to Claude, just without that context. The transcript shows a notice with the hook's name, the timeout that fired, and the fact that the output was discarded. A command hook run with `async: true` is the exception to this behavior.

To have the prompt blocked when the hook times out, Amara sets `onFailure: "block"`.